Threshold compaction support extends beyond Opus and Sonnet to nine Haiku, Fable and Mythos models. This Claude Platform beta summarizes older context at a token threshold. Haiku is covered by `claude-haiku-4-5-20251001` and `claude-haiku-5-5`, Fable by `claude-fable-5`, `claude-fable-5-1` and `claude-fable-5-2`, and Mythos by `claude-mythos-preview`, `claude-mythos-5`, `claude-mythos-5-1` and `claude-mythos-5-2`.